**Q: One of my developers saw Claude Code refuse to start once after their organization sign-in expired, and then it launched normally. Others stay blocked. Why the difference?**

Check that developer's version. Claude Code releases before 2.1.336 refuse at most one start after an Enterprise Admin Console organization sign-in ends. After that they can start, but without your connection, which is the provider or gateway on your **Connection** page. Newer versions refuse every start until the developer signs in again, switches to their own account, or signs out.

The wording varies as well. In 2.1.336, the message begins `Claude Code did not start because your sign-in to your organization has ended`, instead of `Claude Code didn't start because your organization sign-in has ended`.